**Some of my Safari users have no screen share button in our Zoom web embed. Is it true that Client View needs a fairly recent Safari for that?**

Yes. In the Zoom Meeting SDK Web, screen sharing on Safari in Client View requires Safari 17+ with macOS Sonoma, and a missing screen share option on Safari is the symptom when that requirement isn't met. The Meeting SDK Web troubleshooting guide in the partner-built Zoom plugin (anthropics/knowledge-work-plugins) offers two ways around it. You can switch to Component View, the SDK's other view, which works with earlier Safari versions, or you can instruct those users to use Chrome or Edge instead.